**Session budgets and negotiated discounts in Claude Managed Agents**

A session budget in Claude Managed Agents (beta) is enforced on list cost, meaning the session's consumption priced at public list rates. The organization's contracted price plays no part in the check. An organization with negotiated discounts hits the cap at the moment the list-price total gets there, and the spend it is billed for might be lower than the cap.